**Output settings for a single turn**

To apply output configuration per turn in the Claude beta Messages API, a developer places `output_config` fields on a `role:"system"` input message. `format` cannot be set this way, because it stays a top-level setting only. The API rejects a message that has no content and no `output_config` fields, although a message with content may pass an empty `{}`. The type describing this per-message configuration is `BetaSystemMessageOutputConfig`.